**Q: My MCP client supports sampling and roots today. Now that they're deprecated, should I stop advertising those capabilities?**

Keep advertising them. Under SEP-2577, the Model Context Protocol (MCP) proposal created on 2026-04-14 that deprecates Roots, Sampling and Logging, capability negotiation is unchanged during the deprecation period. Capability negotiation is how a client and a server tell each other which features they support. Clients and servers that support the deprecated features SHOULD continue to declare the corresponding capabilities.

In your case that means continuing to declare `ClientCapabilities.roots` and `ClientCapabilities.sampling`, while a server that supports log messages goes on declaring `ServerCapabilities.logging`. SEP-2577 is kept as a historical record of the accepted design, so the current MCP specification and its changelog are the place to confirm authoritative requirements.